**Template: questions to send your Anthropic account team about user profiles**

Several decisions about Claude Platform user profiles, which separate each end customer's requests from the rest of your organization's traffic, depend on answers from Anthropic. Send questions like these to your account team. If you have no account team, contact Anthropic support about whether your platform needs profiles.

> 1. We haven't been told that our platform must use user profiles. Does it need them?
> 2. In one feature, end users cannot direct or prompt the model. Should we create profiles for those users?
> 3. We plan to offer end customers zero data retention (ZDR) in a promptable offering. Do the models we offer need ZDR terms, and by what date must user profiles be in place?

**Why question 1:** asking is the right step whenever Anthropic hasn't said that you need profiles or you are unsure about some part of your product.

**Why question 2:** end users are people outside your company who use your product or service. If they cannot direct or prompt the model, ask before you create any profiles, not afterward.

**Why question 3:** on certain models, terms must be in place before you offer end customers ZDR in promptable offerings. A platform offering standard data retention doesn't need those terms, whichever model it offers.

**One task that comes first:** if you offer end customers Enterprise Frontier Safeguards, or ZDR on certain models, start by classifying each offering. The number of user profiles you need follows from that classification.